# Reading the Numbers in Anthropic's Claude Managed Agents Announcement

Anthropic's April 8, 2026 announcement of Claude Managed Agents, its APIs for cloud-hosted agents, made one headline claim and offered several supporting figures. They measure different things.

**The headline claim.** Anthropic said that Managed Agents gets teams to production 10x faster, moving from prototype to launch in days rather than months. The baseline it described was months spent on sandboxed code execution, checkpointing, credential management, scoped permissions and end-to-end tracing, along with agent loops that had to be reworked at each model upgrade.

**A deployment time.** Rakuten, according to Anthropic, deployed each of its specialist agents within a week. Those enterprise agents span product, sales, marketing and finance. They plug into Slack and Teams, where employees assign tasks and get back spreadsheets, slides, apps and similar deliverables.

**A second 10x.** Vibecode uses Managed Agents as its default integration to take customers from a prompt to a deployed app. Anthropic reported that Vibecode's users can spin up that infrastructure at least 10x quicker than before.

**A quality result.** The figure of "up to 10 points" concerns task success and has nothing to do with speed. It came from Anthropic's internal testing around structured file generation, in which Managed Agents improved outcome task success over a standard prompting loop by as much as that margin. The hardest problems showed the largest gains. No model version was given for the test.

**A statement of use.** Anthropic also says that its own sales team runs its inbound on Managed Agents.